A new engineer at one Italian payments company found Claude Code ready on day one with no configuration required, because the tool was shipped to all engineering laptops through a managed device fleet. Reaching full coverage took 30 days after the decision was made, and the work was carried out by IT support. Anthropic's case study describes this deployment at Satispay.